# Post-incident review: a follow-up question that never got its answer

**System.** A Python script calling a self-hosted Claude Managed Agents server with the server API key.

**What happened.** The script created a session with a long first task, then immediately opened the event stream and sent a second question. It exited without printing the answer to that question.

**Investigation.** The developer looked under **Sessions** in the server's console and found nothing. This was expected behavior: a session started with the server API key is shown only to administrators, and the developer wasn't one. Running `ant beta:sessions connect` with the session ID showed the session and its status in the terminal.

**Cause.** The read loop stops when a turn ends. The first turn was still running when the stream opened, and its end stopped the loop before the second reply came.

**What was already correct.** The stream opened before the message was sent, which matters because a stream delivers only events that occur after it opens. The stop conditions were also right:

```python
with client.beta.sessions.events.stream(session_id) as stream:
    client.beta.sessions.events.send(session_id, events=[
        {"type": "user.message",
         "content": [{"type": "text", "text": "Which file was largest?"}]},
    ])
    for event in stream:
        match event.type:
            case "agent.message":
                for block in event.content:
                    if block.type == "text":
                        print(block.text, end="")
            case "session.status_idle":
                if event.stop_reason.type != "requires_action":
                    break
            case "session.status_terminated":
                break
```

The `requires_action` check keeps the loop alive while the session is paused for a tool call. Only your code can answer such a pause when it comes from a custom tool call or a request to confirm a tool call.

**Action.** Confirm that the session is idle, in the console or with `ant beta:sessions connect`, before running the follow-up step.